**Checking that a fork left the original intact**

To verify that forking a Claude Agent SDK session did not alter its parent, compare the two session IDs, which should differ, then return to the parent and see that its thread, such as a JWT refactoring discussion, still continues. Returning takes a `query()` call whose only option is `resume`, holding the parent's ID. The TypeScript form follows; the Python equivalent is `ClaudeAgentOptions(resume=session_id)`.

```typescript
import { query } from "@anthropic-ai/claude-agent-sdk";

const sessionId = "..."; // the original session's ID

for await (const message of query({
  prompt: "Continue with the JWT approach",
  options: { resume: sessionId }
})) {
  if (message.type === "result" && message.subtype === "success") {
    console.log(message.result);
  }
}
```